**Q: If a batch of heavy jobs on Claude Mythos 5.1 uses up our rate limit, is Claude Mythos 5.2 affected? Same question for the Fable models.**

For Mythos, yes. Claude Mythos 5.2, Claude Mythos 5.1, and Claude Mythos 5 all draw from one combined rate limit, so heavy use of one leaves less room for the other two.

The Fable family is arranged differently. Claude Fable 5.1 and Claude Fable 5 share a combined limit with each other, but Claude Fable 5.2 has a rate limit of its own. Jobs on Claude Fable 5.1 therefore don't consume Claude Fable 5.2's limit, and the reverse holds too. Plan capacity with two Fable limits and a single Mythos limit in mind.